`tar -tf` prints the names of the files inside an archive. After using `tar` to copy a session's `/workspace` from a self-hosted Claude Managed Agents server, run it on the archive and compare the listing with the files that you expect to find. That comparison is only half of the verification. The copy step itself must also have finished without printing an error, so read its output too.